**Q: How do I get read access to Zoom Phone call routing, such as queues and auto receptionists?**

The classic OAuth scope for this is `phone:read:admin` ("View all users' phone information"), according to the Classic OAuth Scopes reference in the Zoom plugin of Anthropic's knowledge-work-plugins repository. For call queues, it covers List call queues, Get call queue details, List call queue members and Get call queue recordings. For auto receptionists, it covers List auto receptionists, Get an auto receptionist, Get an auto receptionist policy and Get auto receptionist IVR. It also reads shared line groups, shared line appearances, call pickup groups, monitoring groups, call handling settings and directory backup routing rules.